The Observability Agent, a Claude Agent SDK recipe in Anthropic's claude-cookbooks repository, has two tools in its architecture diagram apart from the GitHub MCP Server. They are WebSearch and Read, and Read is the one for reading files. Both hang from a node labeled Tools, which the agent connects to separately from its GitHub link:

```
Agent --> Tools[Tools]
Tools --> WebSearch[WebSearch]
Tools --> Read[Read Files]
```